Moving the openshell-policy quickstart from its demo to production keeps the same components in place: the dispatcher, the prover and the collector. Rule proposals from agents are turned off with `proposals: false`. This mode of the reference in Anthropic's claude-quickstarts repository, which does not yet have a demo walking through it, is called the Run phase.